`allow` and `deny` are answers an application gives when a Claude Managed Agents tool call pauses for approval under the `auto` permission policy (supported in the Go SDK from 1.72.0). If no person is watching the run, the answer to send is `deny`. A handler that replies `allow` to each and every paused call is the wrong design in all cases, attended or not.